While writing flashcards for a machine-learning revision app, a developer drafts this card: "How did people shape Claude's behavior? They typed out the one correct reply to each question." A reviewer flags the answer as doubtful.

The technique in question is reinforcement learning from human feedback (RLHF), which trains a pretrained language model to behave consistently with human preferences and was used to make Claude a more helpful assistant. In RLHF, the human contribution is a ranking. People are given a set of example texts, two at minimum and possibly more, and put them in order. The reinforcement learning process then pushes the model toward outputs that resemble the texts placed higher.

A corrected card reads: "In RLHF, humans rank two or more example texts, and reinforcement learning encourages the model to favor outputs similar to the higher-ranked examples."